At an architecture firm, the manager planning a change of company login service asks who can carry it out. Staff use Claude on a Team plan, two developers use Claude Console, and several people hold administrative roles.

Switching a Claude organization that already has single sign-on (SSO) to a different identity provider, the service that authenticates users for SSO, requires a specific role, and the role depends on the product. On Claude Team or Enterprise plans, the person must be an Owner or the Primary Owner. In Claude Console, the person must be an Admin. The firm should confirm these roles before the migration begins, so the Team plan side goes to an Owner or Primary Owner and the Console side to a Console Admin.

If a parent organization is enrolled in Centralized Management, parent Owners and Admins manage identity providers at admin.claude.com instead.